Strings such as `"task-budgets-2026-03-13"` and `"server-side-fallback-2026-07-01"` identify Claude API beta features, and a Ruby program cannot hand them to just any method. The ordinary `client.messages.create` in the Anthropic Ruby SDK is the wrong place. Only methods under `client.beta`, for example `client.beta.messages.create`, accept the parameter that carries them, which is `betas:`.

```ruby
client.beta.messages.create(
  model: :"claude-fable-5-2",
  max_tokens: 16000,
  fallbacks: [{model: "claude-opus-4-8"}],
  messages: [{ role: "user", content: "Summarize the key points" }],
  betas: ["server-side-fallback-2026-07-01"]
)
```